After finishing a model in Excel, a user can say "Turn this into the steering-committee deck in the client template" and get slides built in that slide master. The charts are native and editable, and they hold the updated Excel numbers. This Excel-to-PowerPoint handoff is a cross-app move of Claude in Microsoft 365, the Claude add-in that keeps context across the Office apps in one conversation.